Guests at a hotel group complain that its digital concierge, an agent built on Claude, is slow to answer. Product engineer Amara wants to speed it up without letting the answers get worse. In the Claude Cookbooks, Anthropic's collection of code and guides for building with Claude, the Latency optimization recipe takes on this tradeoff. It works through the latency levers on an agent and measures three things: time to first token, task time, and accuracy. Those measurements are used to pick the fastest configuration that clears the developer's own quality bar. Amara decides what level of quality the concierge must reach, and among the configurations that reach it, she chooses the quickest. The notebook is `latency_optimization/latency_optimization.ipynb`, and the README lists it under Advanced Techniques.